The Analytics Agent plugin, which answers plain-English data questions and is listed in the Claude marketplace, works with Snowflake and Databricks. It also works with other warehouses and databases, provided that the user's AI tool can query them. Beyond warehouses and databases, it accepts two kinds of file: CSV and SQLite.